Suppose an existing TRES Finance rollup rule filters on a `methodId` that new transactions no longer match. The finding Claude should report is that the filter looks stale, backed by how many rollups the rule produced versus how many sub-transactions it currently matches, and not that the rule is "useless". A verdict of ineffective is reserved for a rule with almost no past output and also almost no present matches. This standard is set by tres-rollup-review, a skill of the TRES Finance plugin for Claude Code.